An HVAC contractor has approved all the copy for his campaign and opens HubSpot expecting to find both posts and emails queued. The social posts are there, but the emails are not.

That is how Stage 5 of the canva-creator skill, in Anthropic's small-business plugin, is designed. Social posts are staged in HubSpot. Email content is not staged. For each email row in the calendar, Claude presents the approved subject, preheader and body inline, grouped by send date. The owner copies each one into his own email tool, which the skill lists as HubSpot Marketing Email, Mailchimp, Gmail or M365. The final summary lists the emails by date, for example `Jul 15 — "Summer maintenance windows are filling"`, and tells him to copy each one over when he is ready to send.